**Walk me through the actual requests. What does Claude send, and to whom, when it auto-connects a user to my connector?**

In the Enterprise Managed Auth exchange (auto-connect, on Claude Team and Enterprise plans), the user is already signed in to Claude when the flow starts. It goes like this:

1. Claude sends `POST /token` to your authorization server with the jwt-bearer grant and the signed JWT assertion, called an identity assertion.
2. Your authorization server validates the assertion and returns an `access_token` to Claude.
3. Claude sends the tool call to your MCP server with that `access_token` as a Bearer token.
4. Your MCP server returns the tool result to Claude.

Claude talks to two of your components: the authorization server for the token, then the MCP server for tool calls.